The developer of a trivia-night question generator plans to write a list of "worth trying again" failures and a delay schedule around the Claude SDK. Before adding it, she checks what the client already does when the response gives no instructions.

The SDK has defaults for both decisions. If a failed response lacks the `x-should-retry` header, the SDK retries connection errors, timeouts, the statuses 408, 409 and 429, and every status of 500 and above. A 400, 401 or 404 is not on that list. If the response lacks the `retry-after` header, the SDK waits using exponential backoff, a delay that lengthens between attempts, from 0.5 to 8 seconds. When either header is present, the SDK follows it.

One exception applies to language choice: the Go SDK retries some create methods in fewer cases. By default these rules cover up to two retries per request, so her home-made list would largely duplicate them.